**Work done under your name in Slack**

Some of the work Claude does in a Slack channel runs with one person's permissions and is logged under that person's name. This is what happens when a user allows Claude to draw on connectors from their own account for a task of their own. Without that consent, Claude doesn't use them. Claude Tag supports this use of personal connectors, which stay separate from the connectors configured for the channel.